**Why MCP implementations diverge on tool results**

Diverging implementations of tool results in the Model Context Protocol (MCP) trace back to one permission: a single tool response can carry `content` and `structuredContent` together. People writing servers and people writing clients have both found this confusing. The method that permits the combination is `tools/call`, and the roadmap dated 2026-11-16 records the issue under its Improved Primitives priority area as a reason to rework that interface. Any rework is planned only and could be changed or postponed.